Interactions between a household's tax situation, investment accounts and Social Security estimates are easier to find when more of the picture is present. For that reason, a person asking Claude Opus 5.5 to examine a financial plan should supply every document together in one go. The fuller the upload, the more links Opus 5.5 can trace across those files and the stronger its resulting analysis.